**Common-issue checks in the diagnostic command**

The diagnostic command example in the marketplace-considerations reference of the plugin-dev plugin's command-development skill includes a list titled "Checking common issues", which a Claude Code slash command shows after a failed operation:

```markdown
Checking common issues:
- Git repository: $(git rev-parse --git-dir 2>&1)
- Write permissions: $(test -w . && echo "OK" || echo "DENIED")
- Required files: $(test -f config.yml && echo "Found" || echo "Missing")
```

The first line checks for a Git repository. The second prints OK or DENIED for write access to the current directory, and the third prints Found or Missing for the required file `config.yml`.